**Q: Some of our transactions turn up in TRES Finance a little late, and I'm about to set up daily rollups. Is there any way to tell a rule to hang on for stragglers?**

There is an optional field for that, called `bufferInDays`. In a TRES Finance rollup rule, which consolidates repetitive sub-transactions into one entry per day or month, it sets how many days to wait for late-arriving transactions. Its default is 0. The tres-rollup-rules skill in the TRES Finance plugin for Claude Code lists it among the optional fields to set only when needed. A two-day wait would sit beside the required fields like this:

```json
{
  "internalAccountId": 123,
  "assetId": "ethereum_native",
  "platform": "ETHEREUM",
  "balanceFactor": "OUTFLOW",
  "fees": "ONLY",
  "bufferInDays": 2
}
```